**Claude API, Rust SDK: how can I check whether prompt caching is being hit?**

Look at the usage data on the response. The field `message.usage.cache_read_input_tokens` reports how many tokens were read from the prompt cache for that request. This example marks a system prompt for caching, sends the request and prints the count with the `{:?}` debug format:

```rust
use anthropic::types::messages::{CacheControl, TextBlockParam};

let system = TextBlockParam::new(long_system_prompt).cache_control(CacheControl::ephemeral());
let message = client.messages().create(params.system([system])).await?;
println!("Read from cache: {:?}", message.usage.cache_read_input_tokens);
```

`client` is your `anthropic::Client`, `params` is a `MessageCreateParams`, and `long_system_prompt` holds the text to cache. The `anthropic` crate is in beta, so its interface can change in a minor release.